`keep: {"type": "thinking_turns", "value": N}` tells the Claude API's thinking block clearing strategy, `clear_thinking_20251015`, how far back to retain `thinking` blocks. Two kinds of turn count toward N that are easy to overlook: the assistant turn still in progress, and any assistant turn that contains no thinking blocks. The edit below, used with the context editing beta header `context-management-2025-06-27`, retains thinking from the last 3 assistant turns, one of which is the turn in progress.

```python
{
    "type": "clear_thinking_20251015",
    "keep": {"type": "thinking_turns", "value": 3},
}
```